**Setting the Claude Code notification channel**

A user who wants to choose the channel that the Claude Code CLI uses for its own notifications does so inside Claude Code. This is relevant in screen reader mode, available from version 2.1.181, where a terminal bell signals that Claude needs the user and the bell setting lives in the terminal application. For Claude Code's channel, go to notifications after running the command `/config`:

```
/config
```